**One run versus the whole account**

Elena administers her company's Claude Platform account and has already set spend limits for the organization and for each workspace. Her worry is a single runaway agent job, and she wonders whether a limit on individual jobs would make her existing limits redundant.

The feature for the single job is the session budget in Claude Managed Agents, available under the `managed-agents-2026-04-01` beta. It is a maximum list cost set when a session is created, and the session goes idle with stop reason `budget_reached` when its running total reaches that cap.

Its scope is exactly one run. It does not bound an organization, a workspace, or a day of traffic, so many separately capped sessions still add up. Elena keeps her organization and workspace limits in place and asks developers to add session budgets, which compose with those limits and do not replace them.